An internal-tools builder at a garden centre wants a manager to click "approve" on a review screen before any price change the assistant proposes goes through.

The `merchant_agent_sdk` package in Anthropic's anthropics/commerce-agents repository supports this with approval marks on the toolset that `make_options` returns. `toolset.pending_host_approvals()` yields staged changes that carry no mark yet. When the operator approves one, the host marks it, asks the agent to apply it, and clears the mark after that turn returns:

```python
for change in toolset.pending_host_approvals():
    if operator_approved(change):              # your surface
        toolset.host_approve(change.change_id)
        ...                                    # ask the agent to apply it
        toolset.host_clear(change.change_id)
```

Here `operator_approved` stands for the builder's own review screen. The order matters: `host_approve` comes before the apply request, and `host_clear` comes once that turn has returned.